**Q: An engineer wants our Slack workspace taken off the members-only runner pool. I've got Claude Tag API access, so which call do I make?**

No call will do it. A self-hosted runner pool that only some members may use is a restricted pool, and the Claude Tag API can't move a channel or workspace onto one or off one. Ask an organization owner to make the move in claude.ai, where Claude Tag settings are at **Organization settings > Claude Tag**. If you try through the API anyway by changing or clearing `environment_id`, the update returns `400` with `runner_pool_restricted`. The API is in beta, uses the header `experimental-claude-tag-2026-10-21`, and is available to Claude Enterprise organizations only.